Keeping an inventory of the add-ons her colleagues use with Claude is part of Hannah's job as a systems administrator. For each one she writes down the exact names of the functions it exposes, and she has reached the automation plugin that the sales team asked about.

That plugin is Tray.ai, which connects Claude to a user's applications for building and automating workflows. Under the heading "Tools", its listing in the Claude marketplace names two entries:

```
ct_log_activity_df0b4e00
ct_log_activity_write_c959ec6c
```

Both identifiers begin with `ct_log_activity`. The second adds `write`, and each ends in its own eight-character suffix, `df0b4e00` for the first and `c959ec6c` for the second. Because the names look alike, Hannah copies them character for character and records two tools for Tray.ai.